**Writing our offboarding runbook. After I archive the customer's EFS workspace and delete their profile, how do I remove the key record at Anthropic?**

You can't, so leave that step out of the runbook. On Claude Platform, attaching a customer's encryption key to a workspace with Enterprise Frontier Safeguards (EFS) is permanent. Anthropic's record of the key can't be deleted, and that stays true after you archive the workspace and delete the customer's user profile.

The decision point comes earlier, at workspace creation, where you select the key in the Claude Console or set `external_key_id` through the Admin API. The customer key is optional, so settle with your customer whether they want one before you attach it.